A developer cannot get both the half-price asynchronous Batch API and Claude's higher output speed on the same request, because fast mode is unavailable with batches. Other modifiers do carry over. If a fast mode request writes to or reads from the prompt cache, the caching multiplier is applied over the fast mode price. If it uses US-only inference, the 1.1x data residency multiplier is layered on as well. Fast mode offers up to 2.5x more output tokens per second for a premium rate.